A volleyball league's overnight job labels Claude projects by club. It jumps straight into a loop over hundreds of projects, and it tidies each project ID first by lowercasing it and cutting off the leading characters to fit a database column.

Two rules for code that calls the Claude Admin API project tag endpoints (beta, header `ce-project-tags-2026-10-09`) apply here. First, list the organization's tag keys, the label categories, at the start of every run:

```
GET https://api.anthropic.com/v1/organizations/apps/project_tag_keys
```

If List Project Tag Keys returns a `404` error, stop the run and don't enter the loop. Second, treat a project ID as an opaque string and send it unchanged. The developer removes the lowercasing and trimming, widens the column, and passes the stored ID exactly as received in `/projects/{claude_project_id}/tags`.